A design studio founder outside the United States is hiring a junior illustrator and notices that her draft letter mentions a 401(k) and asks whether the role is exempt or non-exempt. She asks whether those lines belong in her letter at all.

The draft follows the offer letter template in the job-post-builder skill of Anthropic's Small Business plugin. Its legal reminder names three default clauses as US terms: at-will employment (either side may end the relationship at any time), FLSA exempt status (the Exempt / Non-Exempt row in the Position Details table), and 401(k), which appears among the example benefits. Outside the US, the template says, these "are placeholders for the equivalent local terms, not defaults." Employment law varies by jurisdiction, so she replaces each with its local equivalent and has qualified legal counsel review the letter before using it.